**Is it `block.from.model`? Python gives me a syntax error when I try to read a fallback block.**

Add a trailing underscore: `block.from_.model`. In the Anthropic Python SDK that is the model that declined, and `block.to.model` is the model that continued.

```python
for block in response.content:
    if block.type == "fallback":
        print(f"{block.from_.model} declined; {block.to.model} continued")
```

These blocks come from the Claude API's beta server-side refusal fallbacks, enabled with the `fallbacks` parameter on a model such as Claude Fable 5.2. Each `fallback` content block marks a switch point, and you get one per model that ran and declined that turn. Sticky turns carry no `fallback` block, so a loop that prints nothing doesn't prove the original model answered. To cover those turns, look for a `fallback_message` entry in `response.usage.iterations`.